Calling Claude through Microsoft Foundry from Go takes a resource and a way to authenticate. The environment variables `ANTHROPIC_FOUNDRY_RESOURCE` and `ANTHROPIC_FOUNDRY_API_KEY` can hold them. In code, the resource goes in the `Resource` field, and authentication goes in `APIKey` or, for Microsoft Entra ID, `AzureADTokenProvider`. These fields belong to `foundry.ClientConfig`, the value accepted by `foundry.NewClient(cfg)` in the Anthropic Go SDK package `github.com/anthropics/anthropic-sdk-go/v2/foundry`.